Sofia is designing a database table to track her team's background memory reorganization jobs. She needs an identifier for each job and wants to know which time columns must allow empty values.

In the Claude API these jobs are dreams, created with `POST /v1/dreams` (beta, `anthropic-beta: dreaming-2026-04-21`) to reorganize a memory store from past sessions. A dream object has `type: "dream"` and a unique `id` of the form `drm_...`. It carries three RFC 3339 timestamps. `created_at` records when the dream was created, and lists of dreams are sorted by it, newest first. `ended_at` records when the dream reached `completed`, `failed`, or `canceled`, and is `null` while it is `pending` or `running`. `archived_at` is `null` unless the dream has been archived. Sofia makes those last two columns nullable. The Dreams API is in research preview, so these shapes may change.